**Subsessions in the Zoom Video SDK**

"Subsessions" is the approach that takes the place of breakout rooms in the Zoom Video SDK. According to the breakout-rooms reference in the Zoom plugin's meeting-sdk skill (anthropics/knowledge-work-plugins), the Video SDK does not have native breakout rooms. The developer handles the work in three parts:

1. Create separate Video SDK sessions.
2. Move participants between those sessions programmatically.
3. Implement the app's own room management logic.

The reference points to a Zoom developer blog post for more: https://developers.zoom.us/blog/build-breakout-rooms-for-video-sdk/